A developer is scripting design changes with an AI agent and has reached a call whose arguments he cannot remember. He needs to know exactly which parameters the method takes and what it returns, and a guess is not good enough.

The CoDesign plugin in the Claude marketplace ships a skill named `api` for that question. The plugin's listing describes it as "Authoritative TypeScript signatures for the CE.SDK CreativeEngine." It is meant to be used whenever the exact signature, parameter types or return type of an `engine.*` method is needed, where `engine.*` stands for any method on the engine. The developer's question touches both parameter types and return type, so `api` is the matching skill. CoDesign's separate `guide` skill holds prose explanations and recipes, while `api` supplies the signatures themselves.